Aiko is reviewing page layouts in a very long Claude Code conversation full of screenshots. Each turn now prints `API Error: an image in the conversation could not be processed and was removed.`, and Claude responds as though her newest screenshots were never attached. Reattaching them changes nothing.

Her version number is worth checking. Before v2.1.299, in a long conversation with many images, Claude Code could remove the images attached last instead of the one that was over the limit. The `was removed` line therefore repeated on every turn, and Claude didn't see the new images. Updating Claude Code to v2.1.299 or later addresses that cause. Resizing screenshots before pasting also helps, since the API's limit is 3000 pixels on the longest edge when more than 20 images are in context.